**Picking weekdays for a weekly Zoom meeting**

Monday and Wednesday are written as `'2,4'` when scheduling a weekly recurring meeting through the Zoom REST API. The numbers come out that way because the week is counted from Sunday as 1, which makes Monday 2 and Wednesday 4. The days are joined with commas into a single string. In the "Weekly Team Sync" example of the Zoom plugin's Meeting Automation guide, that string goes in the `recurrence` object under `weekly_days`:

```javascript
weekly_days: '2,4',  // Monday, Wednesday (1=Sun, 2=Mon, etc.)
```